**Audit rubric: is this Claude model x effort x thinking sweep set up correctly?**

Score a sweep before its first pass runs. The sweep is one stage of a measured latency search on a Claude API workload with an eval; the *baseline* is the current setup.

| Criterion | Pass | Fail |
|---|---|---|
| Caching | Settled before the sweep by timing one representative request shape cold against cached, repeated; part of the baseline once kept | Left open while models are compared |
| Caching on the eval | If this search turned caching on, the first pass includes one baseline without it | Accepted on timing alone |
| Direction | Models above the current one as well as below | Only smaller models |
| Model list | All current-generation models the account can call; older ones only if the project runs one now or the user asks | A hand-picked few |
| Settings | Every effort level and thinking setting (on, off, up-front thinking off) that each model accepts | One grid assumed for all models |
| Provenance | Read from the current Models Overview, Effort Parameter and Thinking documentation | Recalled from memory |
| Isolation | All other levers at baseline settings | Other levers changed during the sweep |
| Subagents | Their model and effort searched as their own axis; cost limit per task applied to the whole configuration | Limit checked on the main model only |

The Direction row is easy to get wrong when speed is the goal. Model, effort and thinking form one space: a larger model at lower effort can beat a smaller one at higher effort on both axes, and the reverse can happen as well. Tuning one dimension at a time, or looking only downward from the current model, leaves those configurations unmeasured.